**Q: I keep my IP matters organized in the claude-for-legal ip-legal plugin. If I run an infringement triage while a matter is open, it leaves a note in that matter's history, right?**

Yes. The infringement-triage skill in Anthropic's ip-legal (IP Counsel) plugin tells Claude to append a one-line entry to the matter's `history.md` file. The condition is that a matter is active; the instruction applies only in that case. The entry is added to the end of the file and is a single line. It is separate from the triage memo, the flag list of factors cutting each way, which Claude saves in the matter's `outputs` folder when matter workspaces are enabled and the matter is active.